# Three kinds of tool failure on the Claude API, compared

Tool use can go wrong in three places, and the developer's job is different in each. Client tools are executed by your code, whereas server tools such as web search are run by Claude internally.

| Failure | Example | Who reports it | What can follow |
|---|---|---|---|
| Client tool throws an error | Network error while fetching weather | You, with `is_error` | Claude calls again or tells the user |
| Claude's call is invalid | A required parameter is absent | You, with `is_error`, or you improve the definition | Claude calls again with the gap filled |
| Server tool error | Network issue in web search | The API, in the tool's result block | Usually another approach or an explanation |

**Execution errors.** Put the message in `content`, set the flag and send it as a `user` message:

```json
{
  "role": "user",
  "content": [
    {
      "type": "tool_result",
      "tool_use_id": "toolu_01A09q90qw90lq917835lq9",
      "content": "ConnectionError: the weather service API is not available (HTTP 500)",
      "is_error": true
    }
  ]
}
```

**Invalid calls.** The same shape works with `content` such as `"Error: Missing required 'location' parameter"`, which keeps the conversation going and lets Claude supply what it left out. The usual cause is that Claude had too little information to use the tool correctly. While you are still developing, the best remedy is to write fuller `description` values in the tool definitions and run the request again.

**Server tool errors.** Developers never answer these with an `is_error` result. The error is already present in the result block that the API returns, and in most cases Claude carries on from there.